**Files, messages and batches on the Claude API**

Three parts of the Claude API handle different stages of a workload: storing inputs, producing a response, and processing a set of requests.

The *Files API* deals with stored files. It supports uploading a file, downloading a file and referencing a file inside a message. Expiration is set through a parameter named `expires_in_seconds`. Code written earlier against `files-api-2025-04-14` has a documented series of migration steps, so a team maintaining such code can follow them.

The *Create a Message* endpoint produces the response. Besides its other fields, that response carries a stop reason and a usage object. The usage object reports token counts, among them counts for cache tokens and for thinking tokens. An application that wants to see how much of a request involved the prompt cache or thinking finds those numbers in the same response.

*Batch processing* follows a submit-then-poll pattern. The application sends its requests to the batch API endpoints, then checks back by polling until results are available.

Each developer question maps to one of these. How long an uploaded file lasts is a Files API matter, governed by `expires_in_seconds`. Why a response ended, or how many thinking tokens it involved, is answered by the stop reason and usage object from Create a Message. How a program learns that submitted batch work has results is answered by polling.